**Planning costs tokens before any tool has run**

Asked to audit a repository, Claude first reasons about listing dependencies and then requests a `bash` command. No tool output exists yet, but in Anthropic's illustration 5,000 tokens are already gone, covering the reasoning and the call together. The response halts at `stop_reason: "tool_use"` with roughly 95,000 of 100,000 tokens left. The allowance being drawn down was set as `task_budget: {type: "tokens", total: 100000}`. Task budgets are advisory, in beta on the Claude API, and enabled by the `task-budgets-2026-03-13` header.